**Does the reporting skill in Windsor.ai for CRM work across all six CRMs, Zoho CRM and ActiveCampaign included? I assumed it did.**

Your assumption holds. The crm-insights skill in the Windsor.ai for CRM plugin for Claude works across HubSpot, Salesforce, Pipedrive, GoHighLevel, Zoho CRM and ActiveCampaign, all through Windsor.ai. Its job is to report, rank, compare and trend CRM performance, and it is meant for questions about things like contacts and companies. By contrast, the crm-manage skill, which makes confirmed changes, names only HubSpot, Salesforce, Pipedrive and GoHighLevel.